An API key's `scope`, returned for each key by the Claude Admin API, states where the key can work. There are two shapes. A key scoped to one workspace names that workspace:

```json
{"type": "workspace", "workspace_id": "wrkspc_..."}
```

A key scoped to the organization has only a type, and it can work in several workspaces:

```json
{"type": "organization"}
```